`marketplace_app:read` is a Zoom classic OAuth scope described as "View your marketplace app information". The Zoom plugin's scope reference in anthropics/knowledge-work-plugins associates it with five APIs: Get information about an app, Get a user's app requests, Validate an app manifest, Export an app manifest from an existing app, and Get webhook logs.